`fast-mode-2026-02-01` is the beta header that fast mode required on Claude Opus 4.7 when support was added on May 12, 2026. Fast mode was a research preview that delivered significantly faster output token generation at premium pricing. Along with the header, the request set these two fields:

```json
{
  "model": "claude-opus-4-7",
  "speed": "fast"
}
```

Pricing, rate limits, and waitlist access matched those of Claude Opus 4.6 fast mode.